A knitting-pattern marketplace has a Python backend and a TypeScript admin service. Both need to reach the same support assistant on AWS, including what it remembers about each seller. The TypeScript developer copied a property name from the Python code, and her editor doesn't recognize it.

On Amazon Bedrock, where Claude Managed Agents is in beta, the SDK supports three resources: agents, sessions and memory stores. Python reaches them as:

```python
client.beta.agents
client.beta.sessions
client.beta.memory_stores
```

TypeScript uses the same names for the first two and a camel-case name for the third:

```typescript
client.beta.memoryStores
```

That spelling is the fix for her service. Other Claude Managed Agents guides describe the Claude API and may show different names. On Amazon Bedrock, both developers should use the names above regardless.